**Installed Claude Code with brew. Set `"autoUpdatesChannel": "latest"` and nothing changed. Why?**

Homebrew installs of Claude Code pay no attention to `autoUpdatesChannel`, the setting that normally chooses between the stable and latest release channels. With Homebrew, the cask you installed determines the channel. The `claude-code` cask follows stable, a version typically about one week old, while the `claude-code@latest` cask follows the most recent release. To get the newest versions, use `claude-code@latest`. On these installs `claude update` also defers to `brew upgrade`, so upgrades go through Homebrew.